**Post-run notes: a Compliance API cleanup job after a Claude Enterprise pilot**

A team finished a pilot and wrote a job to clear out the test chats and projects. The job used an Enterprise Admin API key. Three things went differently than the author expected.

**The job could not find what to delete.** The key held only `delete:compliance_user_data`. A delete scope doesn't cover read endpoints, so the lookup step needed `read:compliance_user_data`. That scope reads chats, files, projects, and artifacts. It also reads session transcripts, organization users, group members, and, in beta, user preferences.

**Claude Docs documents were still present afterward.** This is the defined behavior. When a chat is deleted, its other artifacts go with it, but its code artifacts do not, and Claude Docs documents are code artifacts. The same `delete:compliance_user_data` scope can delete code artifacts, as well as chats, files, projects, and project documents, so the fix was an added deletion step and not an added scope.

**The Activity Feed was unreadable.** The author wanted the job to read the feed as well. That takes a separate scope, `read:compliance_activities`.

The final key held:

```text
read:compliance_activities
read:compliance_user_data
delete:compliance_user_data
```

The fourth Compliance API scope, `read:compliance_org_data`, was not needed. All four share one precondition, which the runbook now lists first: they work only while the Compliance API is on.